**Q: Reviewing a PR: the Claude Fable 5.1 loop uses the `clear_at` beta for its batching reminder. What message sequence should I see per tool round?**

Expect three entries in a fixed order. In Python, with the `mid-conversation-system-clear-at-2026-08-21` beta enabled:

```python
BATCH_NUDGE = (
    "First privately list what you need next; then request every item "
    "that doesn't depend on another's result in this one response."
)

messages.append({"role": "assistant", "content": response.content})
# run the tools and build tool_results
messages.append({"role": "user", "content": tool_results})
messages.append(
    {"role": "system", "content": BATCH_NUDGE, "clear_at": "next_user_message"}
)
```

The assistant turn comes first, unmodified. The user turn follows and holds nothing but tool results. Last is a new turn-scoped system message, which the Claude API clears once a later user message exists. Flag code that alters the assistant content or removes earlier reminder copies.